**Our product has a workspace per department, so I planned one Claude user profile per department. Good mapping for Linked billing?**

**Answer:** Only if each department has its own Claude organization. In Linked billing (beta on the Claude API), the organization that gets linked is whichever one your customer selects while approving your app. Your own account structure doesn't settle the mapping, so ask the customer how their teams use Claude organizations:

- If several departments share one Claude organization, use a single user profile for all of them.
- If every department has a separate organization, use one profile for each organization.

A user profile is the record in your organization whose ID tells Anthropic whom to bill. Within one app, an organization links to just one profile.